A team behind a code-review service has a new end customer, a game studio, almost set up on Amazon Bedrock. The studio has a user profile, a dedicated project linked to that profile, and a bucket and key saved on the project. The team wonders whether anything remains before the studio's retained Claude prompts and responses are covered.

One onboarding step is left: enrolling the project in Enterprise Frontier Safeguards (EFS), the program that keeps retained data in customer-controlled storage. Enrollment happens per project, using the program identifier `anthropic-efs` and the opt-in value `enabled`:

```bash
aws bedrock put-trusted-access-program-project-enrollment \
  --program-identifier anthropic-efs \
  --project-identifier "$PROJECT_ID" \
  --opt-in enabled \
  --region us-east-1
```

Here `PROJECT_ID` holds the ID of the studio's project. With this step done, the team can send the studio's requests, naming the project and the linked profile each time. EFS applies only to the models that it covers.